**When an MCP server's push loops and listeners stop**

Push delivery in the Model Context Protocol (MCP) Events Extension can involve internal polling loops, which the server SDK runs per subscription, and listeners. Neither outlives the client request that carries the events. SEP-3415 (2026-10-05), in its non-normative guidance for server SDKs, ties all push state to that request, so closing it shuts the loops and listeners down. The request in question is `events/stream`.